# The four Sonnet models as advisors, from narrowest reach to widest

The advisor tool (type `advisor_20260301`) is in beta on the Claude API, Claude Platform on AWS and Claude Models on Google Cloud (Anthropic managed). It lets the executor, which is the model doing the task, consult a second model, the advisor, for strategic guidance mid-generation. Four Claude Sonnet versions can fill the advisor role, and each newer one covers the executors of the version before it and adds more.

**Claude Sonnet 4.6** (`claude-sonnet-4-6`) advises two executors: Sonnet 4.6 and Haiku 4.5. It also marks the lower bound of the general pairing rule, which asks that an advisor be at least as capable as Sonnet 4.6 and at least as capable as the executor.

**Claude Sonnet 5** (`claude-sonnet-5`) advises five: Haiku 5.5, Sonnet 5, Opus 4.6, Sonnet 4.6 and Haiku 4.5. Claude Haiku 5.5 (`claude-haiku-5-5`) covers exactly the same five when it is the advisor.

**Claude Sonnet 5.5** (`claude-sonnet-5-5`) advises eight. To the five above it adds Sonnet 5.5, Opus 4.8 and Opus 4.7. A Sonnet 5.6 executor does not accept it.

**Claude Sonnet 5.6** (`claude-sonnet-5-6`) advises nine: Sonnet 5.6, 5.5, 5 and 4.6, Opus 4.8, 4.7 and 4.6, and Haiku 5.5 and 4.5.

The family stops there. Opus 5, Opus 5.5, Opus 5.6 and the listed Fable and Mythos executors accept no Sonnet advisor of any version.

Family names alone do not settle a pair, since Sonnet 5.5 can advise Opus 4.8 while Sonnet 5 cannot. The capability rule holds only in general, and the executor's list of supported advisor models determines which advisors are valid.